Advisor, one of the Anthropic-defined tools on the Claude API, runs on the server side and is currently in beta. A request declares it and names an advisor model alongside the request's top-level executor model. Being server-side, it spares the client the exchange in which application code executes a tool and sends back a `tool_result` block. In Go it is declared with `anthropic.BetaAdvisorTool20260301Param`.